The Amazon Bedrock model access page in the AWS console is where to check the criteria for a Claude model that isn't on the open-to-all list. Amazon Bedrock sets criteria for each Claude model individually. These six are open to all Amazon Bedrock customers:

- Claude Fable 5.1
- Claude Fable 5
- Claude Opus 4.8
- Claude Opus 4.7
- Claude Sonnet 5
- Claude Haiku 4.5

Region availability for Claude in Amazon Bedrock (`bedrock-mantle`) is listed separately from these access criteria.